**Q: I keep writing one-off SQL to answer metrics questions. Could Claude Code do that for me, and does it matter that only some of our data is in BigQuery?**

Claude Code can do it. Ask Claude to use the `bq` CLI to pull and analyze metrics on the fly, and keep a BigQuery skill checked into your codebase. A skill is a repeatable workflow stored at `.claude/skills/<name>/SKILL.md` and shared with the team. The Claude Code team's take on this setup is: "Personally, I haven't written a line of SQL in 6+ months."

Your other data is not necessarily excluded. The same approach works for any database that has a CLI, MCP, or API.